`version` and `claude_code_version` are the two inputs of the release workflow for the Claude Agent SDK for Python, the GitHub Actions workflow defined in `.github/workflows/publish.yml`. `version` is the package version to publish, for example `0.1.5`. `claude_code_version` is the version of the Claude Code CLI to bundle, for example `2.0.0` or `latest`.